**The `user` message that carries a bash tool error**

A `user` message is the container for a failed result from the Claude API bash tool (`bash_20250124`), the client tool whose commands your application runs. Its `content` array holds a `tool_result` block with `type`, `tool_use_id` (the ID of Claude's `tool_use` request), the error text in `content`, and `is_error`.

```json
{
  "role": "user",
  "content": [
    {
      "type": "tool_result",
      "tool_use_id": "toolu_01A09q90qw90lq917835lq9",
      "content": "Error: command did not finish within 30 seconds",
      "is_error": true
    }
  ]
}
```

This example reports a command that exceeded a 30-second limit.